Recorded sign-ups on a language-learning site dropped sharply last week, and the product manager wants to know why the count moved. He also has a new feature coming and must write down what should be tracked for it.

The `ga4-events-and-key-events` skill covers both tasks. It ships in Google Analytics Skills – Automations.app, a plugin available in the Claude marketplace. The skill audits four aspects of Google Analytics 4 (GA4): event counts, taxonomy (how events are named and organized), parameter availability and key-event trends.

For the sign-up drop, he uses it to diagnose the count change. For the new feature, he uses it to draft a measurement specification. In both cases the skill is meant to work without changing settings, so he receives a diagnosis or a draft and his GA4 settings stay as they were.